**Q: In the claude-quickstarts `openshell/` demo, sending a `user.message` returns 400 `waiting on responses to events [...]`. I assume the poller retries eventually and I should just wait?**

Waiting won't help. When `ant beta:sessions:events send` returns that 400, `on-work.sh` exited non-zero on that session's work item. `on-work.sh` is the script that the host's poller runs to start the worker in an NVIDIA OpenShell sandbox, so its failure means nothing answered the agent's tool call, and nothing retries it.

Read what `on-work.sh` logged and fix that problem first. An image that the gateway cannot pull is one cause that leaves a session in this state. After the fix, create a new session instead of resending to the old one.